Partial text from a Claude Managed Agents session became visible during generation on June 30, 2026, so a client no longer had to wait for the full `agent.message` event. The stream in question was:

```
GET /v1/sessions/{session_id}/events/stream
```

Previews came as `event_start` and `event_delta` events, and only for connections that asked for them. The opt-in was the query parameter `event_deltas[]`.